When replaying a conversation to Claude Fable 5.2 or Claude Sonnet 5.5, an application has to decide what to do with the model's earlier thinking blocks. The default is to return each assistant turn unchanged, since removing that thinking may fail the request or raise the output tokens you pay for. The exception is any turn retained after a compaction summary: separate rules say when its thinking goes back and when it is taken out, and failure remains possible. Both points apply to Claude models with preserved thinking, which also include Claude Haiku 5.5 and Claude Opus 5.5.